**Q: Initial Agent, Harvester, Tuner at ABC Legal: what does each one do?**

They are the three roles in the self-improving loop that ABC Legal built on Claude Managed Agents. The Initial Agent does the work, usually in real time as a job comes in or a document comes back, and records an audit trail of each action. The Harvester runs hourly or daily and collects human feedback from Slack, where each thread reply or emoji reaction becomes a labeled data point. The Tuner runs weekly, looks across everything at once, and proposes a change to the prompt or config, not to the model's weights. It only drafts the change as a pull request. A human reviews it and merges it.